A measured noise bar gives two parts of a Claude model × effort cost walk a number to work with: the margin over the quality floor, and the promotion rule that decides when a probed cell (one model at one effort level) replaces the incumbent configuration. The bar captures how much the eval score moves on sampling alone. It is obtained before the walk begins, in either of two ways: repeat runs of the incumbent configuration, or pass@k computed over results files that already exist.